**Does default effort change when moving from Claude Opus 5 to Opus 5.6?**

*We're migrating a TypeScript service on the Claude API and never set effort explicitly. Do we keep the same thinking depth?*

The default differs. Claude Opus 5 defaults to effort `high`, while Claude Opus 5.6, Claude Sonnet 5.6 and Claude Opus 5.5 default to `medium`. On those three models thinking is always on, and `output_config.effort` is the control for its depth. To keep the `high` setting your service had implicitly, state it in the request:

```typescript
const response = await client.messages.create({
  model: "claude-opus-5-6",
  max_tokens: 16000,
  output_config: { effort: "high" },
  messages: [{ role: "user", content: "What is 27 * 453?" }],
});
```

Without that line, Opus 5.6 runs at `medium`.